**I finished the AI Fluency course and want to talk it over with Claude. What should I actually ask?**

Claude Academy's "AI Fluency: Framework and Foundations" course suggests uploading a copy of the AI Fluency Framework to Claude and offers four directions for the conversation:

- Discuss how the 4D competencies (Delegation, Description, Discernment, and Diligence) apply to your degree program or your job.
- Explore how the framework might evolve as AI capabilities advance, and what new competencies might become important.
- Ask Claude to identify, based on your conversation, which competencies you seem to understand well and which you might need to develop further.
- Share an exercise you did in the course and analyze it together to improve your competencies.